# Help desk thread: three kinds of "read-only" in Claude Tag

**Asked by a C# developer:**

Our admin tool uses the Claude Tag API beta (we are a Claude Enterprise organization). One domain entry in a Bundle shows the **Read-only** label in claude.ai, yet my update went through. A different entry, a block entry, refused my delete with `400` and `domain_read_only`. Which signal should I trust?

**Answer:**

You are looking at separate things that share a name.

- The **Read-only** label in claude.ai is about the HTTP methods that the entry allows. It says nothing about whether the API can edit the entry.
- The `read_only` field in the API response decides that. Your C# SDK calls it `ReadOnly`, as does Go, while Java and PHP use `readOnly`.
- Claude Tag read-only mode is a third concept, unrelated to the field.

Check `ReadOnly` before you write. When it is `true`, the entry carries a setting that this API can't set. You can still fetch and list it, but updates and deletes both return `400` with `domain_read_only`.

**Follow-up:**

Can my tool show why the block entry is locked?

**Answer:**

Only in part. An approval requirement is one possible cause. An entry that needs approval is returned as a block entry and refuses requests the way a block entry does, and no field separates it from other read-only block entries. If `Action` shows a block and `ReadOnly` is `true`, your tool can't conclude that approval is or isn't involved. In C# and Go you will also find the request selectors under `Match`, with the methods in `Methods`.